**I keep seeing Mem come up as something you can add to Claude. What is it, and what does connecting it actually get me?**

Mem is listed in the Claude Marketplace, where its listing calls it "The AI notebook for everything on your mind." It is a notebook that holds your notes as a knowledge base. According to the listing, connecting that Mem knowledge base gives Claude the full context of your "second brain," the listing's phrase for the notes and ideas you keep in Mem. In practice, the link means Claude can work from what you have stored there when you ask it something. The Marketplace page for Mem has an "Add to Claude" link for setting up the connection.